# Troubleshooting: finding usage figures for a Claude plugin used only inside an organization

**Situation.** You built a Claude plugin (a package of skills, an MCP connector, commands or agents, in any combination) and rolled it out to your own organization without listing it in Anthropic's directory. You want to know whether it is being used, and you are looking in the developer portal.

**Cause.** The developer portal is the home of figures for directory listings. A plugin that you distribute on your own, or keep inside your organization, has its figures in Claude Code or on the plugin's page in claude.ai instead.

**Fix.** Pick the place that matches where your colleagues work.

*Colleagues use it on claude.ai.* Open the plugin's page in claude.ai. Adoption and activity figures are shown on that page for a plugin or skill used within the organization.

*Colleagues use it in Claude Code,* Anthropic's command-line coding tool. For a plugin rolled out to these users, the organization can measure two things: what the plugin costs in context, and whether it is used at all. When the question spans the whole organization, rely on OpenTelemetry events, which answer organization-wide questions about the plugin.

**Related check.** To inspect skills from within a Claude Code session, run this command:

```
/skill-doctor
```

It shows what each installed skill costs in context and how often Claude has invoked it.